**Q: My docket is mixed, with some weeks spent bringing claims and others defending them. If the litigation-legal plugin saves one side at setup, how does it avoid getting the other half of my cases wrong?**

It asks again at the matter level. For users who represent both sides, or whose side varies, the `/cold-start-interview` skill in anthropics/claude-for-legal has the interview capture the default and leaves the case-by-case question to individual skills.

Five skills are named for this: `demand-draft`, `subpoena-triage`, `matter-intake`, `chronology` and `claim-chart`. The condition is that they ask per matter when the side changes the output.